**New to the Admin API here. I only care about our batch limits. Do I have to fetch everything and filter it myself?**

The server can filter for you. Both list endpoints in the Claude Rate Limits API, the organization one and the workspace one, take an optional `group_type` query parameter that narrows the response to one category. In the Python SDK, with an Admin API key in `ANTHROPIC_API_KEY`:

```python
client = anthropic.Anthropic()

rate_limits = client.organization.rate_limits.list(group_type="batch")

for entry in rate_limits:
    for limit in entry.limits:
        print(f"{limit.type}: {limit.value}")
```

This iterator requests further pages automatically as needed. The accepted values are `model_group`, `batch`, `token_count`, `files`, `skills`, and `web_search`, although `token_count`, `files`, and `skills` come back with an empty `data` list.